**Leaving room for another CAD connector**

If a new CAD connector appears later, the claude-for-manufacturing plugin's handoff format for design variants is meant to accept it without being redesigned: the connector would be added as one more allowed value of an existing enum. That is why the adapter interface is kept, although only Fusion currently implements it. The enum in question is `cad_backend`, a header field in the plugin's variant manifest contract, which describes what `design-space-explore` emits and `trade-study-report` consumes.